Code that runs a client tool for the Claude API receives its arguments in the `input` object of a `tool_use` block, and a call missing a required parameter has to be handled as an error. To have those inputs follow the schema you wrote for the tool, set `strict: true` on the tool definition. The feature this turns on is called strict tool use.